**Q: If Claude drafts the design spec, our policy checks still happen at a review meeting a few weeks later, right?**

Not in the process that Anthropic's AI-native SDLC playbook (August 21, 2026) describes. In its Design stage, the live policy is read and applied while the spec is being written, instead of being discovered in a review weeks later. The organization's skills, which hold its brand, security, compliance and UX policies, act as constraints on the spec.

Three things are logged in version control: the spec, the prompt that produced it, and the skill versions in force. People remain accountable. The product owner signs off the spec and routes any concerns flagged in it to the named policy owners.